Two colleagues at a logistics firm disagree about their nightly code review. Hana wants a more capable model looking at the routing code, while Oscar wants a cheaper one. Both agree that the model should change only when someone decides to change it.

They use the Claude Cookbook's scheduled repository reviewer, a Python recipe on the Claude Agent SDK. It names its model in one setting, `MODEL`, which holds a model alias. Swapping that alias trades cost against capability, in whichever direction they settle on. Because the model is pinned in `MODEL`, the change stays deliberate: it is an edit that one of them makes.

After a swap, the `cost_usd` figure in each run's summary line gives a client-side estimate of cost. Watching it for a few cycles tells them whether the budget ceilings still fit.